**I launch Claude Code with `CLAUDE_CODE_NO_FLICKER=1`. If it crashes on startup, it'll switch me to the classic renderer like everyone else, right?**

No, that variable bypasses the fallback. With `CLAUDE_CODE_NO_FLICKER=1` set, Claude Code draws the session in fullscreen rendering, its research preview display mode, even when an earlier fullscreen start failed. The session also isn't added to the count of failed starts.

```bash
CLAUDE_CODE_NO_FLICKER=1 claude
```

The failed-start count covers only sessions that went fullscreen through the `tui` setting, an accepted startup dialog, or Claude Code's default. If you enabled fullscreen with this variable and want to turn it off, unset `CLAUDE_CODE_NO_FLICKER`.